**Q: In Bypass permissions mode I expected no interruptions, but Claude Desktop's Code refused `cd build && rm -rf *` without even asking me. Why?**

Your configuration most likely has `blockReadsOutsideWorkingDirectories` on. Claude Desktop v6.28899.2 (2026-11-19) tightened that managed key for Code sessions that have it on, in the Auto and Bypass permissions modes.

Two things changed. More shell commands began asking first. In addition, a command that changes folder and then deletes everything there began being refused outright, with no prompt to approve. Your command has exactly that shape:

```bash
cd build && rm -rf *
```

With the key on, Bypass permissions mode does not spare you these prompts or this refusal.